**Q: How do I get Claude Code to match our house style without spelling out every convention?**

Point it at examples that already exist and tell it to follow them. The Claude Code prompt library shows this for code, comments, and documents.

New code modeled on existing code:

```
look at how the existing webhook handler is implemented to understand the pattern, then build a payments webhook handler the same way
```

Documentation comments:

```
find the public functions in src/auth/ without JSDoc comments and add them, matching the style already used in the file
```

The approach extends to prose. Ask Claude Code to read the past documents in a folder to learn their structure and voice, then draft a new one. Use your own handler, directory, and folder names in each case.